**Capping a product title's length or a rating's range**

Suppose Claude should return a product title of limited length and a rating between two bounds, using structured outputs to fit a JSON schema. The natural keywords for those limits aren't supported as constraints. With most Claude SDK helpers the schema still goes through, because the limits are relocated from the sent schema into description text on each field. In Java the outcome is a rejection by the SDK's local schema validation. The keywords involved are `minLength` and `maxLength` for the title and `minimum` and `maximum` for the rating, and they are examples, not the full list.